Elena, a firmware developer, returns to a conversation that she began long ago on Claude Code 2.1.285. She has since updated to 2.1.318 and wonders whether the model's earlier reasoning from that conversation will still be there when she resumes it.

It may not be. Claude Code 2.1.288 had a fix that kept the model's earlier thinking when resuming a conversation started on 2.1.286 or earlier. Claude Code 2.1.318 removed that fix, so that thinking can now be dropped. Elena's conversation started on 2.1.285, which falls within "2.1.286 or earlier", so the removal applies to it. She should not count on the earlier thinking being kept after she resumes on 2.1.318.